A company offering Enterprise Frontier Safeguards (EFS) to its customers on Amazon Bedrock needs a place for retained Claude prompts and responses. It does not follow the storage procedure described for Claude Platform; the setup goes through AWS. The key's ARN, the bucket's ARN and the ID of the account owning the bucket are saved on each end customer's Bedrock project with the AWS CLI command `aws bedrock put-project-data-retention-storage`.